`start_as_current_span`, a method on an OpenTelemetry tracer, opens a span of your own that becomes the parent of any Anthropic Python SDK call written inside its `with` block. The tracer comes from `trace.get_tracer("my-service")`. Session calls in the SDK's beta namespace can be wrapped like this; below, `client` is an `Anthropic()` client and `session` is an existing session.

```python
from opentelemetry import trace

tracer = trace.get_tracer("my-service")

with tracer.start_as_current_span("summarize_issues"):
    client.beta.sessions.events.send(
        session.id,
        events=[{"type": "user.message", "content": [{"type": "text", "text": "Summarize the open issues"}]}],
    )
```